Suppose an app using Claude on Google Cloud's Vertex AI edits its system prompt and leaves its tool schemas untouched. The next response may report both `cache_read_input_tokens` for the tools and `cache_creation_input_tokens` for the new system prompt in its usage field. That outcome depends on the tool schemas being long enough by themselves to meet the minimum length for caching, since a breakpoint below the minimum writes nothing. A mixed read and write of this kind is prompt caching's partial read.